**Q: I've got a pile of app store reviews and a CSV from our last survey, but no interviews at all. I assume `/research-synthesis` in Anthropic's Design plugin is really only meant for interview transcripts?**

No, both of your inputs are on its list. The `/research-synthesis` skill, from the anthropics/knowledge-work-plugins repository, names six kinds of material that it accepts:

- interview transcripts or notes
- survey results, either as CSV or as pasted data
- usability test recordings or notes
- support tickets or feedback
- NPS/CSAT responses (Net Promoter Score and customer satisfaction surveys)
- app store reviews

Interviews are one entry among the six, so your survey CSV and your reviews are suitable input for the command.